# Design note: an organization-wide plugin catalog for Claude Code

**Proposal.** Keep our Claude Code plugins in one plugin marketplace.

**What it is.** A marketplace is an ordinary directory or repository. What makes it a marketplace is a `.claude-plugin/marketplace.json` file that lists the plugins and states where to fetch each. We push it to our git host, and each colleague with access runs one command to register it in Claude Code, after which they can install plugins from it.

**Fit with our needs.** The repository can stay private. It can list any number of plugins, so new ones join the same catalog. If we later want uniform coverage, an administrator can require the marketplace on every machine.

**File contract.** The file lives at `<marketplace>/.claude-plugin/marketplace.json`. Reviewers should check for these fields:

| Level | Required fields |
|---|---|
| Marketplace | `name`, `owner`, `plugins` (an array) |
| Plugin entry (each object in `plugins`) | `name`, `source` |

**Rollout plan.** Nothing has to be hosted for the first test, because the whole process runs on one laptop:

1. Create the marketplace directory.
2. Add a plugin to it.
3. Write `marketplace.json` and validate it.
4. Register the directory as a marketplace.
5. Install the plugin from it.
6. Confirm that the plugin loaded.

This local trial is representative, since colleagues go through the same loop once the marketplace is hosted at a location they can reach. We will push to the git host after step 6 succeeds for the first plugin, then add the remaining plugins as further objects in the `plugins` array.